Connecting a folder by its path to a Cowork task became stricter in Claude Desktop v5.11492.0 (2026-11-12), for tasks that run on the user's computer. Claude began to refuse a path that goes through a link inside a folder such a task uses, if that link leads outside the folder. The way around a refusal is to choose the folder at its real location instead of a link to it.